**Effort shows medium on a Foundry deployment name**

Adaeze uses Claude Code through Foundry, where her model is selected by a deployment name that her platform team chose. She had been working at high effort without setting anything, and after an update the level was medium.

Claude Code 2.1.359 (January 5, 2027) changed the default effort from high to medium for Mythos Preview and for model names that Claude Code doesn't recognize. Gateway aliases and Foundry deployment names are examples of such names. Medium was already the default for current models, and the change brought these cases in line with them.

Only the default moved. To keep high effort, Adaeze runs this command in Claude Code:

```
/effort high
```

Someone on Mythos Preview or on a gateway alias keeps high effort the same way.